Ten minutes is how long a platform waits, counted from the first new object in its bucket, before it sends real traffic under Enterprise Frontier Safeguards (EFS) on Claude Platform. That new object is the sign that the EFS setup is functioning. In a bucket that the platform holds, on Amazon S3 or Cloud Storage, the places to watch after sending test requests are `slab/` and `safeguards-data/slab/`.